# Worked Example: Reading the First Half of server.js

This walkthrough follows the Express server of the Hello World Zoom App, the quick start in the partner-built Zoom plugin for Claude, from its packages to its first route.

The project depends on express ^4.18.0, cookie-session ^2.0.0, axios ^1.6.0 and dotenv ^16.0.0. Its `start` script runs `node server.js`, its `dev` script runs `nodemon server.js`, and the server listens on `process.env.PORT` or 3000.

Session handling comes next. The quick start says that Zoom's embedded browser requires SameSite=None, and the `maxAge` below equals 24 hours:

```javascript
app.use(cookieSession({
  name: 'session',
  keys: [process.env.SESSION_SECRET],
  maxAge: 24 * 60 * 60 * 1000,
  sameSite: 'none',
  secure: true
}));
```

A middleware function then adds OWASP security headers, which the quick start describes as required for Zoom Marketplace approval:

```javascript
app.use((req, res, next) => {
  res.setHeader('Strict-Transport-Security', 'max-age=31536000');
  res.setHeader('X-Content-Type-Options', 'nosniff');
  res.setHeader('Content-Security-Policy', "frame-ancestors 'self' zoom.us *.zoom.us");
  res.setHeader('Referrer-Policy', 'same-origin');
  next();
});
```

The `/install` route is the first user of the session. It produces three values: a random code verifier, a code challenge derived from that verifier, and a random state. Two of them, the verifier and the state, go into the session:

```javascript
const verifier = crypto.randomBytes(32).toString('hex');
const challenge = crypto.createHash('sha256').update(verifier).digest('base64url');
const state = crypto.randomBytes(16).toString('hex');

req.session.codeVerifier = verifier;
req.session.state = state;
```

Finally the route sends the browser to `https://zoom.us/oauth/authorize`, passing `client_id`, `response_type=code`, `redirect_uri`, `code_challenge`, `code_challenge_method=S256` and `state` as query parameters.